The security engineer at an insurer, Lars, has a script named `scripts/check-endpoints.sh` that fails when a field tagged pii in the OpenAPI schema reaches a log call or a raised error. He has been running it by hand and pasting the findings to Claude.

A Claude Code `PostToolUse` hook, a command that runs after a matching action such as an edit, can deliver those findings for him. The hook captures the script's output, and on failure prints the rule and the findings to stderr before exiting with code 2. Here `$file` is the edited path, and the hook has already changed into the checkout that holds it:

```bash
if ! found=$("$CLAUDE_PROJECT_DIR"/scripts/check-endpoints.sh "${file#"$PWD"/}"); then
  echo "secure-api-review rule 4: a pii field reaches a log or an error message." >&2
  echo "$found" >&2
  exit 2
fi
```

Exit code 2 shows both parts to Claude. The edit is not undone, but Claude can fix the line.